**My budget counter for compactions never moves off zero. I set a `trigger` and check the stop reason. What did I leave out?**

Most likely `pause_after_compaction`, which defaults to `false`. The budget pattern for threshold compaction on the Claude Messages API (beta) puts the trigger and the pause flag in one `compact_20260112` edit, then increments a client-side counter when `stop_reason` is `"compaction"`. In Python:

```python
TRIGGER_THRESHOLD = 100_000

response = client.beta.messages.create(
    betas=["compact-2026-01-12"],
    model="claude-opus-5-6",
    max_tokens=16000,
    messages=messages,
    context_management={"edits": [{
        "type": "compact_20260112",
        "trigger": {"type": "input_tokens", "value": TRIGGER_THRESHOLD},
        "pause_after_compaction": True,
    }]},
)
if response.stop_reason == "compaction":
    n_compactions += 1
```

This check misses one kind of pause. If safeguards block the summary, the stop reason is `refusal`, so look for the `compaction` block itself to catch every pause.